A request to make a video smaller, to convert it to H.265/HEVC, AV1 or VP9, or to get it ready for WhatsApp is the kind of request one Claude plugin component is described as being meant for. The component in question is contenta-video, part of the VideoRecompress Studio plugin listed on claude.com, and it works through the `videorecompress` command-line tool.